Two environment variables, `ANTHROPIC_CUSTOM_HEADERS` and `ANTHROPIC_WEBHOOK_SIGNING_KEY`, are honored unconditionally by clients that `anthropic.NewClient` builds in the Anthropic Go SDK v2, the release for Claude API version `2026-10-21`. In v1 there was a condition: the SDK read them only when neither the environment nor a profile on disk held a credential. A value that v1 skipped for that reason takes effect after the upgrade.